**Trust, access and removal for Claude custom connectors**

A custom connector joins Claude to a remote MCP server, which exposes an outside service's tools and data over the Model Context Protocol. The service can be an arbitrary one, and Anthropic has not verified it. Connecting gives Claude the ability to access data in that service, and potentially to modify it, within the permissions you hold. Two habits follow: connect only to remote MCP servers you trust, and stay aware of what Claude does with web connectors.

Access is typically granted through OAuth. You sign in to the application and approve specific permissions, after which Claude can act there on your behalf. Your actual password is never visible to Claude in this process.

Removing a connector takes one of two routes, depending on whose it is. For your own, go to your connectors and locate the "Connectors" section. Select the connector, open its three-dot menu, choose "Remove," and follow the prompts.

An organization's connector on a Team or Enterprise plan is removed in Organization settings > Connectors. Owners and Primary Owners can do this on the organization's behalf, and on Enterprise plans so can anyone whose custom role includes Manage access to Libraries. The three-dot menu on the connector's row holds the option that removes it for everyone, with wording such as "Remove from your organization" or "Remove from your team."